Priya has taken over observability for a team that exports its Claude telemetry to an outside collector, and she wants to see from Terraform how the traces side of one destination is set up. The Anthropic Terraform provider, which is in public beta, offers the `anthropic_beta_telemetry_destination` data source. It reads one OpenTelemetry destination, identified by its `tdst_...` ID in the required `destination_id`. The read-only `traces` block holds the destination's trace settings in four attributes: `content_mode` (String), `enabled` (Boolean), `endpoint_url` (String) and `max_content_bytes` (Number). Together they tell her what the exported spans contain, whether traces are received, where they are posted, and how much content one span can carry.

```hcl
data "anthropic_beta_telemetry_destination" "collector" {
  destination_id = "tdst_..."
}

output "trace_settings" {
  value = data.anthropic_beta_telemetry_destination.collector.traces
}
```